**How do I log the request ID when a Claude API call succeeds?**

That depends on the SDK language. Python and TypeScript put it on top-level response objects as `_request_id`, with a leading underscore. Rust also has it on top-level response objects, as `request_id()`. In Python:

```python
client = anthropic.Anthropic()

message = client.messages.create(
    model="claude-sonnet-5",
    max_tokens=1024,
    messages=[{"role": "user", "content": "Hello, Claude"}],
)
print(f"Request ID: {message._request_id}")
```

The other Anthropic SDKs take a different route. With C#, Go, Java, and PHP, you reach the ID through the raw-response accessor, such as `.withRawResponse()` in Java or `->raw` in PHP. With Ruby, you get it through middleware. The value is the one sent in the response's `request-id` header.